Code Review in Claude Code finds, verifies and ranks bugs in pull requests (PRs), but it does not approve them. Approval is still a human call. Anthropic describes the role of the feature differently: in its words, Code Review "closes the gap so reviewers can actually cover what's shipping."